A crossword publisher's developer is drawing up a chart of where his puzzle-checking agent's data would sit, comparing a hosted setup with running the tools on the publisher's own server. Two cells remain empty: how long conversations last, and which data arrangements apply.

Sessions in Claude Managed Agents (beta) are stateful resources, and their transcripts persist until you delete them. Managed Agents is not currently eligible for Zero Data Retention (ZDR) or for HIPAA Business Associate Agreement (BAA) coverage. ZDR has one exception: self-hosted Managed Agents under Legacy ZDR.

The column for the publisher's own server gets one more entry. With a self-hosted sandbox, the copies of tool inputs and outputs on your infrastructure are yours to retain or delete, so the developer decides how long those copies stay on that server.